**We run `claude-haiku-5-5` for cheap tasks and `claude-fable-5-2` for hard ones. Are both in scope for refusals and fallback pricing?**

Both are. Claude Platform lists twelve supported models for refusals and fallback pricing:

- Haiku: `claude-haiku-5-5`
- Sonnet: `claude-sonnet-5-5`, `claude-sonnet-5-6`
- Opus: `claude-opus-5`, `claude-opus-5-5`, `claude-opus-5-6`
- Fable: `claude-fable-5`, `claude-fable-5-1`, `claude-fable-5-2`
- Mythos: `claude-mythos-5`, `claude-mythos-5-1`, `claude-mythos-5-2`

The amounts follow each model's own prices. Refusals and fallback have no charge of their own, so a billed refusal costs what any other request costs on the model that ran it. A retry on another model is charged separately at that model's prices. The rules apply on every platform.